# How to follow a Claude directory submission from review to publication

These steps apply to authors whose organization has submitted a remote MCP server as a connector to the Claude directory.

1. **Open the dashboard.** Go to claude.ai/directory/manage in the developer portal. Submitting a connector gives your organization this submissions dashboard, which you use to track review, monitor a published server's health and usage, and edit the listing.

2. **Find the submission.** Every submission from your organization is listed with its current status. Open one to see its full details along with any reviewer feedback.

3. **Respond to requested changes.** If Anthropic asks for changes, the reviewer's comments are posted on that submission's detail page. Address them and resubmit from the same page.

4. **Expect Not live before publication.** The health badge, which summarizes a server's recent reliability, reads **Not live** while the server is unpublished. Health appears only after publication.

5. **Check the label at launch.** A newly published connector carries the **Community** label by default. Becoming Verified is a matter of connector verification and does not come with publication alone.

6. **Give the badge time.** After the server goes live, the badge can read **Not enough data**. That status means request errors haven't been measured yet. The metrics are in beta and update daily, so look again after a later update.

The two waiting statuses point to different situations. **Not live** concerns publication, whereas **Not enough data** concerns measurement.